When a concerning lab value or another adverse event (AE) known to be linked to the intervention occurs, the protocol needs to say how the dose is modified, and, if appropriate, to lay out a de-escalation schema with intervention modifications. Participant withdrawal reasons stay out of that discussion and are handled by cross-reference. These rules sit in Dosing and Administration, Section 6.1.2 of the FDA Clinical Protocol Template in Anthropic's anthropics/healthcare clinical-trial-protocol skill.